**I was about to paste my tunnel token straight into the compose file for cloudflared. Is that how the Claude MCP tunnel setup does it, and what else does that service need?**

The token stays in your shell. In the Docker Compose quickstart for MCP tunnels on Claude Platform (research preview), you export `TUNNEL_TOKEN` with the value copied from the tunnel's **Connection** section in the Claude Console. The compose file lists only the variable name, which passes the value through:

```yaml
cloudflared:
  image: cloudflare/cloudflared@sha256:0e56c13c7058fcef9c4f0e7d83372f82330548dbf8f8b366f3d8b506526d93b2
  command: tunnel --no-autoupdate run --url http://localhost:8080
  environment:
    - TUNNEL_TOKEN
  network_mode: "service:mcp-proxy"
  restart: unless-stopped
```

The image is pinned by digest. The command targets `http://localhost:8080`, matching the port on which the tunnel's proxy listens, and `network_mode` is set to `"service:mcp-proxy"`, naming that proxy service.